**`undefined` is not a safe stand-in for `null`**

`urlPolicy: undefined` in the TypeScript SDK leaves the browser toolset's URL policy option unset, exactly as if you had omitted it, so no URL gets checked. `urlPolicy: null` does the opposite: the SDK refuses each `navigate` to a URL. Python's `url_policy=None` behaves like `null`. This fail-closed rule in the beta toolset keeps an empty configuration value from turning checks off unnoticed. With `MyBrowser` as your driver class:

```typescript
new MyBrowser(backend, { urlPolicy: null }); // refuses every navigate to a URL
new MyBrowser(backend, { urlPolicy: undefined }); // URLs go unchecked
```